**The base branch has fallen behind**

A backend developer at a company with a third-party deployment of Claude Desktop never refreshed his local `main` by hand. It seemed to stay current whenever he started a Code session with a worktree, a separate Git working copy for the session. Lately his checked-out `main` lags behind his teammates' merged work.

The app had been doing that refresh for him. On third-party deployments, Claude Desktop v5.1231.0 (2026-11-10) stopped updating the checked-out base branch in the background after it makes a worktree for a session. Updating that branch is now his step, run with the branch checked out:

```
git pull
```

The change was reported for third-party deployments of the app.